**Choosing which domains are reachable**

Allowing only package managers, allowing a custom list of domains, allowing all domains, or leaving outbound access off entirely: a Claude Enterprise admin picks one of these four for the unified Claude experience, the combined Chat and Cowork product. Until someone makes a different choice, Enterprise organizations have it off. The security control that holds these options is called network egress.